A Claude username is a unique public @name on Claude. It also forms part of the web address of the person's Claude profile, which follows the pattern claude.ai/u/your-username. That profile is a place where the person can share artifacts they have made. Claude profiles and usernames are in beta on Ultra plans, and profiles aren't available in Claude Mobile.